Grounding an answer in live data and optimizing token usage are two goals that a single connector in the Claude marketplace says it can serve. For token usage, the stated method is extracting relevant content. The connector making these claims on its marketplace page is Tavily, whose tagline is "Connect your AI agents to the web."